**Q: Our engineers are hard to pin down, so I'd like to gather everything in one meeting. What will the ip-legal patent triage ask me up front?**

The `fto-triage` (freedom-to-operate triage) skill in the ip-legal plugin of Anthropic's claude-for-legal repository asks five intake questions in a single batch, then waits for your answer:

1. **Product, process or feature:** describe the technical essence, not the marketing pitch.
2. **Technical detail:** share architectural diagrams, claim-relevant specs, a public product page or a spec document.
3. **Jurisdictions:** say where it will be made, used, sold, offered for sale or imported.
4. **Known patents:** list a competitor's portfolio, a known SEP (standard-essential patent) pool, an NPE (non-practicing entity) letter or something an engineer mentioned.
5. **Timing:** say how close the launch is.